**A nudge that lasts until the next user message**

An agent has just received failing test output, and the application wants Claude to look at the failures now without carrying that nudge through later turns. The application appends the following once the user message with the `tool_result` blocks is in place:

```json
{
  "role": "system",
  "clear_at": "next_user_message",
  "content": "Read the failing tests before you edit any file."
}
```

Applications using Claude Sonnet 5.5 should not repeat this behind each tool result. The feature is in beta and is called a turn-scoped system message; the request needs the header `mid-conversation-system-clear-at-2026-08-21`.